The `main` function of the Rust client in the Model Context Protocol (MCP) "Build an MCP client" tutorial skips the program name and treats every remaining command-line argument as the command that starts the MCP server. If no arguments remain, it prints `Usage: cargo run -- <server_script_or_binary> [args...]` to standard error and exits with status 1.

```rust
let mut args = std::env::args();
let _ = args.next();
let server_args: Vec<String> = args.collect();

if server_args.is_empty() {
    eprintln!("Usage: cargo run -- <server_script_or_binary> [args...]");
    std::process::exit(1);
}
```